**Pull request reviews without a workflow file**

A team may want its pull requests reviewed automatically and have no wish to look after a GitHub Actions workflow. The Claude Code GitHub Action depends on workflow files kept in the repository, so it brings that upkeep with it. The related product that reviews each pull request automatically, without a workflow to write or maintain, is called Code Review.